**Making an existing task callable over HTTP**

To let outside systems start a Claude Code cloud scheduled task you already have, go to claude.ai/code/routines, click the task and choose **Edit** in the menu beside its name. Clicking **+** in the **Trigger** row and picking **API** brings up a panel, where you copy the **Fire URL**. One more click switches the API trigger on at once, without **Save changes**, and displays a token you will never see again. Put it straight into secure storage, such as your alerting tool's secret store. That click is **Generate token**. The feature is in research preview.